**Q: I have two separate PDFs, each with its own index. Can a Claude-powered agent answer one question that needs both, or do I have to merge the documents first?**

Separate indexes work. The Claude Cookbook's LlamaIndex ReAct agent tutorial (Python, published March 2, 2024, configured with Claude Opus 5.5) builds one index per 2021 10-K filing and wraps each query engine as its own tool, `lyft_10k` and `uber_10k`. A single `ReActAgent` holds both tools and gets this cross-document question:

```python
response = agent.chat(
    "Compare and contrast the revenue growth of Uber and Lyft in 2021, then give an analysis"
)
```

The agent called `lyft_10k` first and `uber_10k` second. It then combined the two observations (tool responses) into one answer that set the companies' growth figures side by side and followed with an analysis of likely factors behind the difference.